`allowedEgressHosts`, the egress allowlist of Claude Desktop on third-party (3P), limits the shell commands that run in Claude Code's sandbox during Code sessions. A sandboxed command reaches only the listed hosts, and an empty list leaves it with no host at all. The limit depends on the sandbox running. On Windows, and on Linux devices that lack Claude Code's sandbox dependencies, shell commands are unsandboxed and can connect to any host that the network allows.